**Known rough edges when Claude Code instances work as a group**

Resuming sessions, coordinating tasks, and shutting down are the three areas with known limitations when multiple Claude Code instances work together under one lead session. The feature concerned is agent teams, which has experimental status. Claude Code ships with it switched off, and it becomes available only after the user opts in with the environment variable `CLAUDE_CODE_EXPERIMENTAL_AGENT_TEAMS` set to `1`.